A whole tool opening next to a Claude conversation became possible, for connectors that support it, with Anthropic's update of November 10, 2026. What came before was more limited, a small live view of a tool shown inside Claude. Both stages belong to the same feature, interactive connectors, which Anthropic first launched earlier in 2026 and then expanded in that November update.